`sandbox.excludedCommands` lists commands that Claude Code runs outside its Bash sandbox, but the entries take a Bash call out only when they cover every command in that call. Some call shapes stay sandboxed even when everything is covered. Consider this list:

```json
{ "sandbox": { "excludedCommands": ["docker *"] } }
```

That entry alone doesn't take the call below out of the sandbox, because nothing covers `npm ci`.

```bash
npm ci && docker build .
```